**Q: I've been burned by `TODO` placeholders in generated code. What's the best way to hand Claude Opus 5 a whole feature, backend through UI?**

Write the complete task specification, give it to Claude Opus 5 at the start, and let the model run. That is how it performs best. End-to-end feature work is among the difficult coding tasks where it is strongest, along with multifile features and larger refactors.

As for placeholders, Claude Opus 5 completes full tasks rather than leaving stubs behind. For a feature like yours, put the backend requirements, the UI behavior and any constraints into that first prompt together, so the model sees the whole job before it begins. For demanding coding and agentic work, you can also step the effort parameter up from its `high` default to `xhigh`.